**Q: Our self-hosted Agent Proxy for Claude Code logged `agent_proxy_hook_missing` when it started. I assumed it would refuse to run without our hook, but it's up. Is the hook being applied?**

It isn't. `agent_proxy_hook_missing` at start means the proxy found no `request` file in the hooks folder, or found no hooks folder at all, and it runs without a request hook. A running proxy is therefore no proof that your hook is active. Install the hook and read it, following the steps for installing a request hook, then restart the proxy and check that the line no longer appears at start.